**Q: Our staff have each had one good result with Claude. How do we turn that into regular competence?**

You're entering the Enablement phase, where every user should gain at least one skill (task instructions for Claude) they rely on and install at least one plugin (a package of skills and connectors). The centerpiece is a hands-on skills workshop, one per department, run by champions, the power users who build for their teams. Every attendee builds at least one skill for their actual work. Support it with 30-minute weekly office hours where a champion screen-shares and unblocks people, a skill of the week posted in the team channel with a short video, and monthly champion demo days that carry ideas across departments.